Turning a real M&A data room into something agents can query is the job of one example in Anthropic's GitHub repository `anthropics/claude-quickstarts`. The documents become a knowledge wiki, meaning a versioned memory store, and the build takes a single dynamic workflow run on Claude Managed Agents. Queries against the wiki follow the build. This example is the knowledge-wiki quickstart, found under `managed-agents/knowledge-wiki`.